**Rolling out Claude Code company-wide: what order do I tackle things in?**

*Is there a checklist? And where does single sign-on fit?*

A Claude Code deployment comes down to five decisions, taken in this sequence:

1. Choose the API provider, which sets where Claude Code authenticates and how it is billed.
2. Decide how managed settings, the organization's policy, reach developer machines.
3. Decide what to enforce: the allowed tools, commands, and integrations.
4. Set up usage visibility to track spend and adoption.
5. Review data handling, meaning retention and compliance posture.

Single sign-on is outside that list. SSO, SCIM provisioning, and seat assignment are all configured at the Claude account level.